An Enterprise user on a Standard or Chat seat has no Code tab, because Claude Code isn't part of those seats. That user can still reach the feature where Claude takes a stream of related work in one conversation and starts a thread for each task. The route is to open claude.ai and choose **Projects** from the sidebar, which leads to the public beta Projects feature.